**Q: We haven't even hired yet, but I gather the international-expansion briefing already asks outside counsel about termination, including how hard it is in practice. Correct?**

Correct. Item 3 of the briefing request in the international-expansion skill, from Anthropic's employment-legal plugin, covers termination. It asks outside counsel for the notice requirements and severance obligations in the country. It then asks how difficult termination is in practice, pointing to protected-cause standards, social-selection rules in RIFs (reductions in force) and reasonable-notice common-law exposure. Finally, it asks what documentation standard the company should establish from day one. The skill says the briefing goes to outside counsel at the start of the engagement.